**What your users will ask after a restore, and how to answer**

Once an operator has replaced the database of self-hosted Claude Managed Agents with a backup, the teams that depend on the deployment will have questions.

**"Can my client reconnect yet?"** Only after the operator has started a test session and seen the agent run a command. If that command doesn't run, clients stay stopped while the operator troubleshoots the deployment.

**"Idle cleanup was off, so why is my `/workspace` empty?"** If the session was created after the backup, starting the sandboxes deleted its `/workspace` files permanently. That happens whether or not idle cleanup is off, and only files copied out beforehand survive. The operator also has to check when it's safe to turn idle cleanup back on.

**"My scheduled deployment isn't running."** If the operator paused scheduled deployments, their creators are asked to unpause the ones that they still want.

**"Which of my stored files are missing?"** In a restored deployment that uses the Files API, `cma-server files audit` lists the files whose contents are gone. The documentation in the new release's archive shows how to run it.

**"Where are the records that we wrote after the backup?"** They aren't in the restored database, but they remain in the `_upgraded` database. Speak up before it's dropped, because the deletion is permanent. When nobody needs the records, a database administrator on Kubernetes runs `DROP DATABASE <database>_upgraded;` from the `postgres` database. On Docker Compose, the operator runs this in the old Compose directory:

```bash
docker compose exec -T postgres sh -c 'psql -U "$POSTGRES_USER" -d postgres -c "DROP DATABASE ${POSTGRES_DB}_upgraded"'
```